**Claude Tag refused a batched Google Cloud call with a `restrict_credential_minting` 403, but the call has nothing to do with keys. Do I have to turn the protection off?**

You may not need to. That reason comes from **Block requests that mint new credentials**, a checkbox chosen when a Google Cloud identity is connected through **Federated agent access**.

If Claude needs the request, and it doesn't create or read credentials or change who has access, ask Claude to send it in a form that the block allows. Examples are separate calls instead of a batch, or REST instead of gRPC.

For any other refused call that Claude needs, review the identity's IAM permissions first, then remove the identity and connect it again with the checkbox cleared.